Tanium Cloud integrates with the Microsoft security stack in four ways, according to its Claude Marketplace listing. It surfaces Tanium data and skills in Microsoft Security Copilot. It streams endpoint telemetry to Microsoft Sentinel. It enriches Microsoft Defender XDR. Finally, it feeds device posture to Microsoft Entra ID Conditional Access.